While filtering a vendor contract audit by change-of-control terms, a legal ops manager wants every answer to be one of the five labels she agreed on, with no improvised sixth. In the corporate-legal plugin's `/tabular-review` skill (anthropics/claude-for-legal on GitHub), such a column has the type `classify` and carries an `options` list:

```yaml
- id: change_of_control
  label: "Change of Control"
  type: classify
  options: [silent, consent_required, consent_not_unreasonably_withheld, automatic_termination, notice_only]
```

The normalization pass, which reads the finished table column by column, checks that every value in a cell with state `answered` appears in that list. An outlier is handled in one of two ways. It is re-classified, or it is bumped to `needs_review`, the state meaning that something was found but a human must make the call.